**Q: Setting a spend limit on the Claude apps gateway. For $500 I send 500 as the amount, and 0 removes the limit, right?**

Both guesses would cause trouble. The `amount` field in a `POST` to `/v1/organizations/spend_limits` is a whole-number string of USD cents, so $500 is `"50000"` and $100 is `"10000"`. Sending `"500"` would set a $5 cap.

Zero means the opposite of unlimited: `"0"` is a zero cap, which blocks every request. For no limit, send `null`. A $500 monthly default for every developer is written this way:

```json
{"scope": {"type": "organization"}, "amount": "50000", "period": "monthly"}
```